**Question:** Planning to tag Claude API spans with each customer's email so support can search traces. Good idea?

**Answer:** It won't work: to protect user privacy, the API discards any `user.id` value containing an email address. Use an opaque identifier such as `4f2a` instead. The mechanism is OpenTelemetry baggage, a set of key-value pairs carried in a request's W3C `baggage` header. Include an entry named `user.id` holding your end user's ID, and the API sets the `user.id` attribute on the API spans for that request. There is one exception. For an organization that has a HIPAA or FERPA data-handling restriction with Anthropic, the API doesn't set `user.id` at all.